Edit access to a shared Claude artifact lets several people work at the same time in a doc, deck, design, sheet or whiteboard, seeing each other's changes as they happen. Claude continues to work on the artifact as well, whenever its creator or a teammate with edit access asks for a change. Sheets and whiteboards (Claude Sheets and Claude Whiteboards) are in beta on paid plans.